`spanProcessors` is the array option on `TracerProvider` (from `@opentelemetry/sdk-trace`) that receives span processors. To print Anthropic TypeScript SDK spans to the console, fill it with one `SimpleSpanProcessor` built around a `ConsoleSpanExporter`. The processor's constructor takes an options object, and the exporter is that object's `exporter` property. Register the provider before the first call that should be traced.

```typescript
import { trace } from "@opentelemetry/api";
import { ConsoleSpanExporter, SimpleSpanProcessor, TracerProvider } from "@opentelemetry/sdk-trace";

const provider = new TracerProvider({
  spanProcessors: [new SimpleSpanProcessor({ exporter: new ConsoleSpanExporter() })],
});
trace.setGlobalTracerProvider(provider);
```